# Glossary: settings for individual Claude products in the Compliance API

The Compliance API's effective organization settings endpoint, `GET /v1/compliance/organizations/{organization_id}/settings`, includes boolean flags for separate Claude products. A setting for a feature that is not available to the organization is omitted from the list rather than reported.

**Claude Tag.** Its flags carry the prefix `claude_in_slack_`, so searching the response for "tag" is the wrong approach. `claude_in_slack_enabled` ("Claude Tag") reports whether members can use it. `claude_in_slack_direct_messages_enabled` ("Allow direct messages") reports whether they can send it direct messages. `claude_in_slack_verified_domain_required` ("Restrict to your verified domains") reports whether a member's Slack email address has to be on a verified domain before that member can connect Slack to their Claude account in this organization.

**Claude Design.** `claude_design_enabled`, labeled "Enable for your organization" for Claude Design, reports whether members can reach the projects they have in standalone Claude Design. Designs that are artifacts fall under `artifact_type_design_enabled`.

**Claude Science.** `claude_science_auto_mode_enabled` applies to the standalone Claude Science desktop app and reports whether members can use auto mode there. Auto mode is the mode in which Claude approves its own actions.

**Claude Academy.** `claude_academy_inference_enabled`, labeled "Claude in Academy", reports whether members can use Claude within Claude Academy.

**Claude for Apple Watch.** `claude_for_apple_watch_enabled` reports whether members can use it, and its admin label is simply "Claude for Apple Watch".